"Requires review" is a value of the Publishing setting for Claude organizations, part of the organization-wide skill management available on Team and Enterprise plans. With Publishing set to "Requires review," skills and plugins that users publish to the organization library need owner approval, so an owner checks them before they reach everyone. Under the "Open" value, anything a user publishes goes straight to the organization library without review and is available to everyone in the organization. Owners are advised to decide on this setting deliberately.